The coding helper in a small web agency's toolchain keeps losing its place. Claude asks to change into a project folder and set an environment variable, yet the next command runs in the original folder with the variable missing. The cause is in the agency's code, which launches a fresh shell for every command.

The Claude API bash tool, through which Claude requests shell commands for an application to run, is designed around a persistent session. The application keeps one bash process alive across tool calls and runs every command inside it. State then carries over: the working directory, the environment variables and any files that a command creates are still present for the next command. The fix for the agency is to start one long-lived bash process and send each requested command to it.